**How to plan access for an application on Claude Platform on AWS**

Claude Platform on AWS is reached from the Claude SDKs through the `AnthropicAWS` client. Getting a request accepted involves two separate matters: configuring the client, and granting permission in AWS IAM (Identity and Access Management).

1. **Settle authentication.** The setup covers SigV4 authentication and short-term API keys. Review both before writing configuration.
2. **Learn the credential precedence.** Credentials are considered in a defined order, which matters when an environment offers more than one.
3. **Supply the workspace and region.** A `workspace_id` is part of the setup, and the platform has region requirements to satisfy.
4. **List the API capabilities the application calls.** On Claude Platform on AWS, every capability needs particular IAM actions, so this list determines what the policy must contain.
5. **Write the IAM policy.** A policy grants access by naming actions and the resource ARNs (Amazon Resource Names) they apply to. Anthropic publishes the action names, the ARNs and policy examples, so copy the names from there.
6. **Check the rules for User Profiles, if you use them.** Claude Platform lets you create, update and delete User Profiles, and the SDKs can attribute a request to a profile. The rules differ by cloud platform, so confirm the ones for your platform before designing around attribution.

Return to steps 4 and 5 whenever the application starts calling a new capability, since the actions it requires may be missing from the existing policy.